**Briefing: skeptic round 1 of the toml 0.10.2 inventory audit**

Anthropic's GitHub repository anthropics/code-migration-kit-with-claude-code preserves artifacts from the kit's first dogfood run, in which the kit was used to migrate the Python library toml 0.10.2 to TypeScript. The library comes from PyPI, is MIT-licensed and was written by uiri and contributors; it was analyzed and never vendored. The files under examples/run1-toml are run artifacts and not runnable demos. One of them, examples/run1-toml/audit-notes.md, is titled "Inventory audit notes (skeptic round 1)" and records a check of the migration's inventory rows.

**Outcome.** All 20 of the 20 rows were confirmed and 0 were refuted. Corrections were still applied, and the notes describe them as corrections to "evidence quality, not types".

**Citation errors in the decoder rows.** Three decoder rows pointed one line too early. One citation was moved from line 35 to line 36, and two were moved from line 148 to line 149. In addition, one recursive `load` call had been mislabeled as a forward to `loads`.

**A reference to nothing.** The row for encoder.py:302 cited a rulebook row that did not exist. Its substantive claim, that the rulebook was silent on the matter, was found to be true, so the fault lay in the citation and the claim itself held.

The receipts behind these artifacts are kept in the repository's RUN-NOTES.md.